**Q: Why would Brand Voice warn me about having just one platform connected?**

The discover-brand skill in the Brand Voice plugin has a rule for the case where only one platform in total is connected: Claude is told to warn the user but carry on. The warning explains that discovery works best with two or more platforms, because that allows cross-source validation, and that results from a single platform will have lower confidence scores. A separate rule still applies, though. If no document platform (Google Drive, SharePoint, Notion, Confluence or Box) is connected, the skill tells Claude to stop instead of proceeding.